**The Android admin helper for Zoom breakout rooms**

The admin helper of the Zoom Android Meeting SDK, returned by `getAdminHelper()`, manages breakout rooms. The Zoom plugin's breakout rooms reference lists four of its methods: `openAllRooms()`, `assignUser(userId, roomId)`, `broadcastToAll` with a message string, and `closeAllRooms()`. `assignUser` also performs moves: calling it again with a new room ID takes the user out of the old room.

```kotlin
admin?.openAllRooms()
admin?.assignUser(userId, roomId)
admin?.broadcastToAll("Please return in 2 minutes")
admin?.closeAllRooms()
```